**Q: I'm poking around Anthropic's knowledge-work-plugins repo and the Zoom plugin has a page called "Flutter Video Sessions." What's it for?**

Flutter Video Sessions is one of the use cases in the partner-built Zoom plugin for Claude, which lives under `partner-built/zoom-plugin` in the anthropics/knowledge-work-plugins GitHub repository. The use case describes the flow to follow when you are building custom real-time video sessions in a Flutter mobile app. The plugin as a whole helps plan, build and debug Zoom integrations, including choosing the right Zoom surface. This use case covers the Flutter mobile case, where the app runs its own video session through Zoom's Video SDK and the developer controls the interface instead of relying on the Zoom Meeting UI.